**We need Claude to summarize several thousand product reviews and turn them into one report. Sending all that volume through our most capable model feels wasteful. How do people structure this?**

A common answer for bulk work like yours is the orchestrator pattern. The orchestrator is the model that hands work out, and it delegates the bulk portion to lower-cost workers. In your job, the individual review summaries are the bulk work that goes to the workers.

This is one of the two common multimodel strategies on Claude Platform, which pair a lower-cost model with a frontier model so that most tokens are billed at the lower rate. For the workers, Claude Haiku 5.5 is worth testing: it's the suggested starting point for the lowest latency and price, and subagent tasks are among its example use cases.